Human confirmation in a computer use application is the step where a person approves a consequential action before it happens. With Claude's `computer_toolset_20260801`, that check should be made before each `tool_use` block runs. Claude can return a batch action, several blocks in one response that the application executes in order, and a batch can complete a multistep action within a single turn. Checking per block places the approval ahead of the step that has consequences.